A travel-itinerary builder tries to point its sign-in callback at a newly bought domain, and the Claude Console rejects the edit without showing any DNS record to add. The same sort of edit saved fine last week. What differs is the status of its Linked billing app (Claude Platform OAuth, beta), which has gone from **Testing** to **In review**.

For an app in testing, the Console looks for proven domains, those whose control the organization has shown through a DNS TXT record, only at publishing. During a review it's stricter: the homepage and every non-local redirect URI must already sit on the organization's proven domains. If they don't, the change is refused and no prompt to prove a domain appears. Local means `localhost`, `127.0.0.1` or `[::1]`. The team has to wait until the review ends to move to the unproven domain.